**Link mode for Claude Code `command` plugin sources**

Link mode applies to a `command` plugin source, where a shell command prints the path of a plugin directory. Claude Code fills the plugin's cache entry with one link per top-level entry of that directory and loads the files in place. It copies nothing, doesn't hash file contents, and doesn't apply the copy-mode size limits of 256 MiB and 20,000 entries. Use it for a directory too large to copy, such as a rendered SDK export. On Windows, Claude Code refuses to install a link-mode plugin, so declare `"mode": "copy"` there.

```json
"source": {
  "source": "command",
  "command": "my-tool claude-plugin-path",
  "mode": "link"
}
```